**Questions and answers on the bolna connector for Claude**

*What is Bolna?*
It is a voice AI platform on which phone-calling agents are built and run.

*What is the bolna connector for?*
The Claude marketplace sums it up in one line: "Manage Bolna voice AI agents and review call history and transcripts from Claude." The listing carries an "Add to Claude" link.

*Does it work without a Bolna account?*
No. The connector requires a Bolna account.

*How does a user sign in?*
Sign-in is done with the user's Bolna account via OAuth.

*How many tools does the connector give Claude?*
There are nine. Grouped by the verb that opens each name, they are:

- **get:** `get_agent`, `get_execution`, `get_user_info`
- **list:** `list_agent_executions`, `list_agents`, `list_batches`
- **create:** `create_agent`
- **update:** `update_agent`
- **delete:** `delete_agent`

*Is deleting an agent among the tools?*
Yes. The `delete_agent` tool appears alongside `create_agent` and `update_agent` in the connector's set of nine.

*Which tool names mention batches?*
Only one does, and it is `list_batches`. Two names refer to executions, `get_execution` and `list_agent_executions`, and one refers to the user, `get_user_info`.